**Conflicts of interest in the NIH/FDA clinical trial protocol template**

Anthropic's GitHub repository anthropics/healthcare contains a Claude Code skill called clinical-trial-protocol, and one of its assets is the file FDA-Clinical-Protocol-Template.md. The template is a suggested format for Phase 2 and 3 trials funded by the National Institutes of Health (NIH) and conducted under a Food and Drug Administration (FDA) Investigational New Drug (IND) or Investigational Device Exemption (IDE) application. Its final stretch runs from 10.1.12 Conflict of Interest Policy through 10.2 Additional Considerations, 10.3 Abbreviations and 10.4 Protocol Amendment History to 11 References.

The instruction for 10.1.12 is a single sentence: the protocol should describe how the study will manage actual or perceived conflicts of interest. Example text follows as a guide, to be customized as needed. It opens with a principle: "The independence of this study from any actual or perceived influence, such as by the pharmaceutical industry, is critical."

Two cases follow from that principle in the example wording. An actual conflict held by anyone with a role in the design, conduct, analysis, publication or any aspect of the trial will be disclosed and managed. A perceived conflict must be managed in a way that is appropriate to the person's participation in designing and conducting the trial.

The example also assigns responsibility. Study leadership, in conjunction with an NIH Institute or Center that the writer names in the placeholder `<specify NIH Institute or Center (IC)>`, "has established policies and procedures" for all study group members to disclose all conflicts of interest. The same parties "will establish a mechanism for the management of all reported dualities of interest."